A bakery chain's ordering agent sends supplier requests every morning, and the chain has frozen all configuration changes until the holiday rush ends. The developer would still like to know where the setup is weak. For an agent on Claude Managed Agents (beta), `/claude-api managed-agents-secure` suits a freeze because it changes nothing. This subcommand of the `claude-api` skill bundled with Claude Code compares the agent with the guide "Secure your Managed Agents deployment" and returns only a report.

The report has three parts: every setting to change, paired with its recommended value; the questions that only the developer can answer; and what the skill did not read. She can file it and apply the changes herself later. Running it takes a current Claude Code (`claude update` upgrades it) and an `ant` CLI set up for the agent's workspace.